**Questions and answers about INC-2010.md, an On-Call Kit test fixture**

*What is this file?*
It is a markdown document at `test-fixtures/corpus/threads/INC-2010.md` in `anthropics/oncall-kit`, Anthropic's On-Call Kit repository. The kit has Claude investigate alerts in an incident channel and post a first-pass diagnosis, after which a human decides what to do. This file is written as a brief chat thread from such a channel.

*Did the incident happen?*
No. The title line reads `INC-2010 — 2026-06-22 (FICTIONAL — test fixture)`. Priya Shah, who handles the `ci-flaky-test` alert, is an invented responder.

*What does the responder check before naming a cause?*
She makes three checks in sequence. Scoping comes first: the failure rate per pipeline for six hours is set against yesterday's, with `sum(ci.test.failures) by (pipeline)`. Next is a timeline check covering the releases feed and the last two hours of merges to `ci/` paths. Last, she takes a single complete failure log from the log store and reads it, where she could have relied on the summary alone.

*What cause and fix does the thread give?*
The root cause is written as "flaky auth test, issuer sandbox slow", and the fix as "skip with expiry."

*When is the incident resolved?*
The final message, stamped +15m, says "metrics back to baseline. resolving." The return to baseline is the thread's stated ground for closing.

*Does the thread name a vendor's tools?*
It names no vendor. The thread mentions "the log store", one of the generic capabilities, such as the metrics source and the pager, that the kit's skills (markdown instruction files for Claude) refer to in place of vendor names.